# Which requests can use async tools in the Claude Messages API

A Messages API request uses async tools when it has the wait tool, a running result or a late result. A running result is a `tool_result` block with `status: "running"`, and a late result follows an earlier result of the same call. Before calling Claude, the API checks every model that the request names, along with the organization that sends it. A failed check returns a 400 `invalid_request_error`.

**The request's model.** The message `does not support async tools` means that the model lacks the feature. One fix is to choose a model that supports async tools. The other keeps the model: turn the async calls into ordinary calls, each with one final result, and remove the wait tool from `tools`.

**Fallback models.** Support on the main model isn't enough, because each entry in the `fallbacks` list needs it too. One unsupported entry produces `uses async tools, which that model does not support`. Remove or replace every such entry, and omit `fallbacks` if the list ends up empty.

**The advisor model.** The advisor tool has its own `model`. When that model lacks support, the message is `cannot be used as an advisor in a request that uses async tools`. Set `model` to an advisor model that supports async tools, or take the advisor tool out of `tools`. Either edit can fail the prefix check if `messages` hold thinking blocks. Removal also has conditions of its own, which are covered in the advisor tool's guidance on multi-turn conversations.

**The organization.** Async tools aren't offered to an organization with HIPAA readiness enabled. Its requests return `not available for HIPAA-configured organizations`, and the fix is to convert the async calls to ordinary calls and drop the wait tool from `tools`.